**Tools run, but nothing appears and approvals go unanswered**

After letting the SDK execute its order-lookup function automatically, a support chat team deleted their event-handling code. Now the chat window stays blank and calls that need a supervisor's approval are never answered.

The session tool runner for Claude Managed Agents in the Go SDK (`client.Beta.Sessions.Events.NewToolRunner`, beta) runs allowed custom tool calls and sends their results. It does not send tool confirmations, and it does not show the agent's messages. It therefore has to run beside an event loop written by the team.

That loop reads `client.Beta.Sessions.Events.StreamEvents` and prints text from `BetaManagedAgentsAgentMessageEvent`. It also keeps its `ask` branch: when `EvaluatedPermission` equals `anthropic.BetaManagedAgentsAgentEvaluatedPermissionAsk`, the call is paused for a decision, and the loop sends an `OfUserToolConfirmation` event with allow or deny. Executing the tool is left to the runner.